`start.sh` and `on-work.sh` are the two host scripts of the NVIDIA OpenShell demo for Claude Managed Agents in anthropics/claude-quickstarts. `start.sh` confirms that the OpenShell gateway answers, builds the image and execs the poller, taking the environment ID from `claude-lock.json` and the environment key from `.env`:

```sh
ant beta:worker poll --on-work on-work.sh
```

`on-work.sh` runs once per claimed work item. It extracts the session token from the item's `secret`, creates or restarts the session's sandbox, pipes the token to `ant beta:worker run` inside it, and stops the sandbox when the worker exits. Items with no token are refused.